**Q: What's the intended way to structure an app on Claude Managed Agents? I've been thinking of the agent as a bundle of settings I build for each run.**

Think of it as a persistent resource instead. The agent's lifecycle is create once, run many, update in place. During setup, call the SDK's `agents.create()` a single time and store the resulting `agent_id` in config, an environment variable or a database. At runtime, every invocation calls `sessions.create()` and references that stored ID, following the shape `sessions.create(agent={type:..., id: ID})`. A session is one stateful interaction with the agent, so sessions are what you create repeatedly. When the prompt, model or tools need changing, update the existing agent, which is versioned, and keep using the same stored ID.